A business reporter preparing a piece on tech founders who give away their fortunes needs the background on the founder of Kakao. In 2021, Brian Beom-su Kim, who founded Kakao, pledged to give more than half of his net worth to social causes. That net worth was $8.9 billion. He launched Brian Impact Foundation to support individuals and organizations that use technology, and especially AI, to solve social problems. The reporter should keep the wording of the pledge precise: it covered more than half of the $8.9 billion, not the whole sum. Anthropic's case study on the foundation gives these details as background to the foundation's later use of Claude.